The internet, internal hosts, DNS, and cloud metadata should all be unreachable for a runner's user or pod. So should the Anthropic API, with two exceptions: runners that register directly, and the period of a proxy rollback. What remains open is the route to the proxy, plus any exceptions listed in the runner egress rule. This is the outbound network rule for Claude Code self-hosted runners that use the self-hosted Agent Proxy, a feature in public beta.